**Failures and refusals travel as results in commerce-agents**

Both failures and refusals reach the caller as tool results in Anthropic's commerce-agents reference code, and neither surfaces as an exception. The two cases look different from each other. Something going wrong inside a tool produces an error result. A call stopped by a gate, meaning one of the code checks placed on tool calls, produces a normal result that carries the gate's name and is built with `ToolOutcome.held`. The guarantee that ties these together belongs to the reference executor: `execute` never raises.